**Decision guide: can the Windsor.ai plugin for Claude read it, change it, or both?**

The listing for the Windsor.ai plugin in the Claude marketplace keeps two lists, one of data to query and one of changes to make. Checking both shows whether the plugin suits a job.

**If the job is reporting on sales, customers or finances,** look at the query list. It includes Shopify, Amazon Seller Central, Klaviyo, HubSpot, Salesforce, GoHighLevel, Stripe, QuickBooks and BigQuery.

**If the job is editing those systems,** four of the nine have listed changes: flows in Klaviyo, records in Salesforce, contacts and invoices in GoHighLevel, and listings in Amazon Seller Central. No changes are named for Shopify, HubSpot, Stripe, QuickBooks or BigQuery.

**If the job is maintaining a Google Business Profile,** the plugin can update hours and listing details, answer reviews and publish posts.

**If the job is building Meta Ads,** the plugin can create campaigns, ad sets and image or video ads. It can also duplicate ad sets, edit targeting, bids and creative, set budgets, pause or enable, and boost posts.

**If the job is controlling spend on LinkedIn Ads, TikTok Ads, Microsoft Ads, Amazon Ads or ChatGPT Ads,** pausing, enabling and budget setting are available on all five. Of these, only LinkedIn Ads has further listed actions, which are targeting, schedules and ads built from existing posts.